A roofer glances at his overnight report and asks his office manager why two durations sit at the very top, above any customer's name.

The report is the digest that the speed-to-lead skill in Anthropic's Small Business plugin produces for scheduled runs. The skill tells Claude to lead with two times, as in its worked example:

```
7 inquiries · median time to draft 4 minutes · oldest draft waiting 6 h 40 m
```

Each has its own purpose. The skill treats the median time to draft, four minutes in the example, as proof that it works overnight. The oldest-draft figure shows how long a reply has waited for approval. It nudges the owner to approve the batch, and the skill calls it the number that keeps response time honest. The roofer's next step is to approve the waiting drafts.